**I manage a sales team, and before rolling out Anthropic's sales plugin I'd like to know: where do I control what it may do in our tools?**

That control sits on each connector, the link between Claude and a tool such as your CRM or email. Every tool on a connector has one of three settings: allow, ask or block. According to the plugin's connectors document, `CONNECTORS.md` in the sales folder of Anthropic's knowledge-work-plugins repository, "The skills never go beyond those settings." The plugin's README says skills can update CRM records, send email, post to chat and book meetings when asked, within each connector's permissions. For scheduled runs, the connectors document points to the README for recommended settings.